A bootcamp instructor wants an automated agent to build a classroom scheduling app and asks how many instruction files he really has to write. For riv2025-long-horizon-coding-agent-demo, the archived agent that builds apps from GitHub issues, the answer is one. Its session manager, `claude_code.py`, loads project files from `prompts/{project_name}/`, and only `BUILD_PLAN.md`, the full project specification, is required.

Three more project files are optional: `EXAMPLE_TEST.txt` for example test patterns, `DEBUGGING_GUIDE.md` for project-specific debugging tips, and `system_prompt.txt` for a project-specific system prompt.

Whatever the instructor supplies, shared prompts in the top-level `prompts/` folder are always loaded. These are the base `system_prompt.txt`, a general `DEBUGGING_GUIDE.md`, and `FRONTEND_AESTHETICS_GUIDE.md`, which gives UI design guidance. Two file names therefore appear at both levels, once as a shared prompt and once as an optional project version.